**`traces.max_content_bytes`**

`traces.max_content_bytes` is the most bytes of content that one exported span can contain for a Claude API telemetry destination (an organization's registered OpenTelemetry endpoint). Content means model prompts and responses, and tool inputs and outputs. The API shortens longer content to this size before it delivers the span. A value of `null` means that only the API's maximum applies. When `content_mode` is `metadata_only`, the destination keeps the value, and it takes effect once `content_mode` is `content`.